# Code Review: Skill and Agent Files for Claude Code 2.1.218 and Later

A teammate submitted a Claude Code skill and an agent markdown file for review. The skill's frontmatter, the metadata block at the top of the file, contained this:

```yaml
---
context: fork
---
```

**Comment 1: foreground or background.** The pull request description said that this skill should not run in the background. Claude Code 2.1.218 (July 22, 2026) made background execution the default for skills with `context: fork`. The opt-out was set per skill:

```yaml
---
context: fork
background: false
---
```

**Comment 2: boolean spelling.** The author asked whether `background: no` would work. Version 2.1.218 added `yes`, `no`, `on`, `off`, `1` and `0` as accepted values for skill and plugin frontmatter booleans, in any letter case, alongside `true` and `false`. Either spelling is valid on that version, though `false` matches the documented form of the opt-out.

**Comment 3: the agent's name.** The agent was named `team:planner`. This must change, because 2.1.218 made agent markdown files reject names containing `:`. The colon is reserved for plugin namespacing. A name such as `team-planner` avoids it.

**Comment 4: nesting.** The agent's instructions told it to start subagents of its own. Claude Code 2.1.217 (July 21, 2026) turned nested spawning off by default, and 2.1.219 (July 24, 2026) lifted the default depth from 1 to 3. Note in the description that `CLAUDE_CODE_MAX_SUBAGENT_SPAWN_DEPTH` controls the depth, and that a value of 1 disables nesting for anyone who sets it.